How much USDC can a Circle agent wallet spend in a single transaction, in a day, in a week or in a month? Those four caps make up the wallet's spending policy, and they can be viewed with the `circle` CLI. When a user asks to see the limits currently in force, the Circle Skills plugin from the Claude marketplace has a skill intended for the job: agent-wallet-policy.